**Q: What comes inside OG Ads Manager?**

The Claude marketplace listing for the OG Ads Manager plugin shows six components under "What's included", and each one works with Opus Growth. The ai-server component deals with websites hosted on Opus Growth AI Server, and analytics-search covers Google Analytics 4 and Google Search Console. Two are tied to specific ad platforms: apple-ads for Apple Ads and chatgpt-ads for ChatGPT Ads (OpenAI Ads). The business-profile component handles Google Business Profile, the Google Maps listing, while client-reporting produces marketing reports.